Working out which organization a Claude Compliance API activity relates to involves three cases. Most Activity Feed events point to the organization in which they took place. Events with no tie to an organization, account-level activities among them, hold `null`. When an activity has been copied to a linked organization, the copy points to that destination. The field holding this value is `organization_id`, and its companion `organization_uuid` gives the same answer in UUID form, so a handler must accept null in both.